The Claude API's beta Create Federation Issuer endpoint (`POST /v1/organizations/federation_issuers`) answers a successful call with HTTP 200 and an object describing the newly trusted OIDC issuer for workload identity federation. The object's `type` is `federation_issuer`, and its `id` is a tagged ID that begins with `fdis_`. An excerpt from the example response:

```json
{
  "id": "fdis_01SDCCSbTxrXDpWc1phhtcfK",
  "type": "federation_issuer"
}
```